**Q: We want our health scorecard to cover money and also how people feel about us. What would the metrics-review skill have us track?**

Two L1 health-indicator groups in the metrics-review skill of Anthropic's product-management plugin cover this. Monetization asks whether value is translating to revenue: free-to-paid conversion rate (for freemium products), MRR/ARR (monthly or annual recurring revenue), ARPU/ARPA (average revenue per user or account), expansion revenue from existing customers, and net revenue retention, which includes both expansion and contraction. Satisfaction asks how users feel about the product: NPS (Net Promoter Score), CSAT (Customer Satisfaction Score), support ticket volume and resolution time, and app store ratings and review sentiment.